**Architecture meeting minutes: adopting Claude progress updates for a shared agent service**

**Topic.** Whether to surface progress updates, the notes Claude writes between tool calls, across all agents on the service.

**1. Hosting.** Priya confirmed that the feature has beta status on each platform where it is offered: the Claude API, Amazon Bedrock, Amazon Bedrock (bedrock-runtime), Claude Platform on AWS, Claude Models on Google Cloud (Anthropic managed), Claude Models on Google Cloud (Google managed) and Microsoft Foundry. It is eligible for zero data retention (ZDR), and restrictions apply to Covered Models.

**2. Model coverage.** The service lets teams pick a model, so the parser has to branch. Updates arrive as `thinking` blocks from `claude-sonnet-5-5`, `claude-sonnet-5-6`, `claude-opus-5-5`, `claude-opus-5-6`, `claude-fable-5`, `claude-fable-5-1`, `claude-fable-5-2`, `claude-mythos-5-1` and `claude-mythos-5-2`. All other models write such notes as `text` blocks.

**3. Interleaved thinking.** Dan asked whether teams must turn interleaved thinking on first, or off. Neither is necessary. The nine supported models write updates in either case, and both can show up in a single response.

**4. Metering.** Chargeback currently tracks thinking through `thinking_tokens`. That figure excludes progress update notes. Each note is counted in `usage.output_tokens`, at the length Claude wrote it and not the length of the summary that users see.

**Actions.**
- Priya: add the nine model IDs to the parser configuration.
- Dan: remove the proposed interleaved thinking prerequisite from the rollout plan.
- Mei: base chargeback for update notes on `usage.output_tokens`.